To pick out Claude in Chrome sessions among those returned by the Compliance API's local session endpoints, check `product_surface`. Transcripts of these sessions joined the endpoints on September 18, 2026, as a beta for Claude Enterprise organizations, readable with the Compliance Access Key already in use provided it holds the `read:compliance_user_data` scope. The value that identifies them is `claude_in_chrome`.